**Scenario: auditing a release branch using only what is in the repository**

A maintainer wants Claude Opus 5.6 (`claude-opus-5-6`) to check a release branch against the project's conventions, without looking anything up on the web. Claude Managed Agents handles this. It is in beta (header `managed-agents-2026-04-01`) on the Claude API, Claude Platform on AWS, and Claude Models on Google Cloud (Anthropic managed).

The web tools are switched off individually through the `configs` list of the `agent_toolset_20260401` toolset. In Python:

```python
agent = client.beta.agents.create(
    name="Release Auditor",
    model="claude-opus-5-6",
    system="Audit the checked-out code against project conventions.",
    tools=[
        {
            "type": "agent_toolset_20260401",
            "configs": [
                {"name": "web_search", "enabled": False},
                {"name": "web_fetch", "enabled": False},
            ],
        },
    ],
)

session = client.beta.sessions.create(
    agent=agent.id,
    environment_id=environment.id,
    resources=[
        {
            "type": "github_repository",
            "url": "https://github.com/org/repo",
            "mount_path": "/workspace/repo",
            "authorization_token": "ghp_your_github_token",
            "checkout": {"type": "branch", "name": "release"},
        },
    ],
)
```

If the agent should later open pull requests, the GitHub MCP server is declared and its `mcp_toolset` goes into the same `tools` list.

The repository arrives with the session, through `resources`. Without `checkout`, the default branch would be used. A commit could be named instead with `{"type": "commit", "sha": "..."}`.

The conventions live as skills in `.claude/skills` at the repository root, and the mount loads them. They are found a single time, from whatever is checked out as the session starts, so this audit uses the `release` branch's copies.

Afterwards the transcript remains, because sessions are stateful and transcripts persist until deleted. Zero data retention (ZDR) does not cover Managed Agents, apart from self-hosted Managed Agents under Legacy ZDR.